While debugging a Claude Code mod, a computer science student wants to leave himself progress notes on screen. He worries that Claude will take the notes as part of the conversation and respond to them.

The method for this is `$.ui.log`, part of the mods API that every hook receives as its first argument, `$`. It adds a dim line to the transcript, and Claude doesn't read that line.

```javascript
on('tool.call', async ($, e, next) => {
  const result = await next(e)
  $.ui.log(e.tool + ' finished')
  return result
})
```

With this hook, a dim line appears after each tool finishes, while Claude still reads the unchanged result. The reverse also matters: `$.ui.log` can't be used to tell Claude something. Text meant for Claude when refusing a tool call goes in the `deny` field of the object that a `tool.call` hook returns.